**Q: I run HR, and our company has outside counsel I can call. Am I right that the setup for Anthropic's employment-legal plugin has a user category for someone like me?**

Yes. The cold-start-interview skill in the employment-legal plugin (claude-for-legal repository) asks who will be using the plugin day to day and gives three choices:

1. **Lawyer or legal professional:** an attorney, a paralegal, or legal ops working under attorney oversight.
2. **Non-lawyer with attorney access:** a founder, business lead, contracts manager, HR or procurement person who has an in-house or outside attorney to consult.
3. **Non-lawyer without regular attorney access:** someone handling the matter on their own.

An HR lead who can consult outside counsel belongs in the second category.